**The Stop button in Claude Tag**

**Stop** interrupts Claude while Claude Tag is working in a Slack channel thread. It is located on the working indicator, the element that appears at the bottom of the thread once Claude picks up a task. The button is specific to channel threads. A DM shows an "is thinking…" line while Claude works, and that line has no **Stop** button.